A user of the clinical-trial-protocol skill from the anthropics/healthcare repository who wants the whole trial protocol in one place, all 12 sections and roughly 5,000-15,000 lines, gets it from the concatenation step, Step 5. That step combines the three section files written in Steps 2, 3 and 4 and creates a single new file as its output, named `waypoints/protocol_complete.md`.